**Our finance team wants a number for what AI coding tools are worth. Does DoorDash treat code output as a reliable measure?**

Only with caveats. Andy Fang, DoorDash's co-founder and CTO, told Boris Cherny of Anthropic in an Office Hours interview that return on investment (ROI) for AI is a little more straightforward to assess in engineering. He acknowledged that code throughput, the volume of code a team produces, is "not a perfect metric" and is gameable, yet he called it directionally correct in a lot of ways. Fang also pointed out that the same project can get done faster with fewer people, which is why he wants the people already on staff using AI as much as possible.